Last week, Claude summarized a park ranger's inbox without trouble. Today he opens a fresh chat, asks about a meeting invitation, and Claude says it can't reach Outlook.

In Claude Desktop for Claude for Government, that access comes from the Microsoft 365 connector. When Claude says it can't reach Outlook, OneDrive, SharePoint, or Teams, the member has disconnected the connector or switched it off in an earlier chat. It stays off in new chats until the member turns it on.

The ranger can restore it himself:

1. He goes to **Plugins > Connectors** (**Customize > Connectors** on earlier versions of Claude Desktop).
2. He selects **Connect** if it shows.
3. He starts a new chat and turns on **Microsoft 365** in the **+** menu.